# How to teach Claude Tag the way your team works

With Claude Tag (available for Team and Enterprise accounts), Claude joins a channel in a workspace such as Slack. While following that channel, it can remember important details and save the instructions that you give it. These steps put that ability to use.

**1. Save a standing instruction.** When you notice yourself explaining the same thing repeatedly, ask Claude to keep it. For example:

> "Remember for this channel: include links directly to the source information in the event spreadsheet when answering questions."

Claude saves the instruction, and you no longer have to repeat it with each question.

**2. Review what is saved.** Tag Claude in the channel and ask to read its memory, meaning the details and instructions that it has retained. This is open to anyone, so a colleague who didn't write an instruction can still see it.

**3. Update the memory when things change.** Tagging Claude is also how a saved instruction gets revised. As with reading, anyone can do it.

**4. Point Claude to reference documents.** If your team keeps a style guide or a checklist, direct Claude to it so that Claude cross-references the document. Should you edit the checklist afterward, Claude stays up to date by default.

**5. Hand over harder work.** Claude learns the team's styles and preferences as it goes. The tasks that you assign can grow more difficult over time as a result.